After hand-editing a small JSON file of preferences, Tomás, a game developer, tries to bring his Claude Code server back up. It won't launch, and the error mentions his file by name.

He passed the file to `claude remote-control --settings`, which supplies settings for the sessions that Claude Code's Remote Control starts. When that file has a problem, such as invalid or malformed JSON, Remote Control does not start, because sessions would skip part or all of the file:

```text
Error: Remote Control did not start, because sessions would skip part or all of the --settings file ./rc-settings.json: Invalid or malformed JSON
```

The end of the message names the problem. Tomás corrects the JSON in `./rc-settings.json` and runs the same `claude remote-control` command again.